Teams that reach Claude through Claude Platform on AWS, through Claude Models on Google Cloud (Anthropic managed), or directly through the Claude API can all give an agent session a target result and a grading rubric. The capability they share is called outcomes, part of Claude Managed Agents. Those three platforms make up its supported list, and none of them is ahead of the others in release stage, since outcomes are marked beta in all three places.